The portfolio-rebalance-review skill, one of the workflows in Anthropic's Claude for Financial Advisors plugin, compares the "last reviewed" date on a client's IPS (investment policy statement) with the firm's stated review cadence. When no cadence is on file, Claude is told to flag anything not reviewed in the last 12 months and to ask the advisor for the firm's actual policy. The skill describes 12 months as a common industry norm for fiduciary accounts. A stale IPS is noted alongside the drift table and does not block the rebalance.